**`getAvailableSpokenLanguages()`**

`getAvailableSpokenLanguages()` is a method of the live transcription helper in the Zoom Video SDK for Windows. It returns an `IVideoSDKVector<ILiveTranscriptionLanguage*>*`, a pointer to an SDK vector of language objects. The partner-built Zoom plugin in Anthropic's knowledge-work-plugins repository calls it and walks the result with `GetCount()` and `GetItem(i)` to build a list of languages.

```cpp
IVideoSDKVector<ILiveTranscriptionLanguage*>* langList = 
    m_helper->getAvailableSpokenLanguages();
```